Reading a passage with its page reference, inspecting a supported scanned-page image, or continuing a longer text section by section are all ways to handle source documents in Claude during patent-litigation research. Access is bounded by record permissions and by whether a document is available. The tool that retrieves those documents and supports this reading is the Ex Parte connector, listed in the Claude marketplace for Ex Parte Enterprise users.